**When reported material can enter model training**

Material that a commercial user deliberately sends to Anthropic is treated differently from ordinary usage. Chats and coding sessions in Claude for Work or the Anthropic API are not normally used for training, but explicitly reported materials may be, as may anything covered by an explicit opt-in to training. A Team or Enterprise plan user who rates a response should know that rating counts as reporting, because Anthropic's own example of explicit reporting is its thumbs up/down feedback mechanisms.